**Timeouts that remain after the request timeout is disabled**

Seeing `Request timed out` in Claude Code is still possible with the request timeout switched off. In a local session, non-streaming attempts remain limited to 300 seconds. Streaming requests stay subject to the deadline for the first response byte and to the body idle timeout, which ends a request when no data arrives, as far as each applies to the connection. All of these outlast the setting that disables the request timeout, which is `API_TIMEOUT_MS` with a value of `0`.